**Briefing: Claude's smart reports beta**

On September 10, 2026, Anthropic announced in its Claude changelog that smart reports were available in beta. The feature is offered on Enterprise plans, and the entry lists its department as IT and admins.

A smart report describes how a team is using Claude. According to Anthropic, it covers four things:

1. The work getting done with Claude.
2. What that work costs.
3. Where sessions run into friction.
4. Which repeated patterns are worth packaging as shared skills.

The first two items describe the work and its cost. The third points to places where sessions with Claude are not going smoothly. The fourth identifies work that recurs often enough to be turned into a skill that people share.

In the product, the feature sits in the Analytics sidebar under the name Smart Reports. The screenshot published with the announcement shows Smart Reports selected there, with two reports listed and each one marked Ready.

Anthropic attached a firm limit on purpose. The reports are for understanding adoption. In the company's words, "They aren't designed and should not be used for evaluating individual performance or making employment decisions." An admin reading a report about a team's friction points or costs is therefore meant to learn how Claude is being taken up in that team, and is not meant to treat the findings as grounds for rating a person or deciding on someone's job.